Staring at an empty editor, the developer of a wedding-seating planner needs to write the permissions document for the AWS key that will encrypt the app's Claude data, and has no idea what it should contain.

Customer-managed encryption keys (CMEK) with AWS KMS use a policy of three Allow statements. `AccountRootAdmin` keeps full control with the AWS account, `AllowAnthropicCMEKCrypto` lets Anthropic's role encrypt and decrypt only for the named organization, and `AllowAnthropicCMEKDescribe` lets that role describe the key.

```json
{
  "Version": "2012-10-17",
  "Statement": [
    {
      "Sid": "AccountRootAdmin",
      "Effect": "Allow",
      "Principal": { "AWS": "arn:aws:iam::<AWS_ACCOUNT_ID>:root" },
      "Action": "kms:*",
      "Resource": "*"
    },
    {
      "Sid": "AllowAnthropicCMEKCrypto",
      "Effect": "Allow",
      "Principal": { "AWS": "arn:aws:iam::915198916910:role/anthropic-cmek-client-us" },
      "Action": ["kms:Encrypt", "kms:Decrypt"],
      "Resource": "*",
      "Condition": {
        "StringEquals": {
          "kms:EncryptionContext:anthropic:org_uuid": ["<ORGANIZATION_UUID>"]
        }
      }
    },
    {
      "Sid": "AllowAnthropicCMEKDescribe",
      "Effect": "Allow",
      "Principal": { "AWS": "arn:aws:iam::915198916910:role/anthropic-cmek-client-us" },
      "Action": "kms:DescribeKey",
      "Resource": "*"
    }
  ]
}
```

The placeholders take the AWS account ID and the Anthropic organization ID (the UUID without `org_`).